**How do I tell whether it's safe to revoke my install's CA on the Claude Enterprise MCP tunnel I connected to by mistake?**

Compare fingerprints first. Print the certificate authority (CA) fingerprint of the install you corrected, then print it for each install of the wrong tunnel. Include installs that are stopped, and use each install's own name when you do it, since an install may not be called `mcp-tunnel`.

If another install on the wrong tunnel prints the same fingerprint as yours, leave your install's CA on that tunnel: revoking it would immediately fail requests for an install still using it. With no match, an Owner revokes it on the wrong tunnel's page. Research preview tunnels need release 3.0.0 or later for these steps.